**Q: I assumed Claude Fable 5.1 emits a thinking block on every turn. My test capture is quick back-and-forth chats, and I can't find any. Is my logging broken?**

Your logging may be fine. Claude Fable 5.1 uses adaptive thinking, and at its default effort it often answers a short turn with no thinking block at all. A test slice built from short exchanges can therefore contain no thinking anywhere.

That matters if you are testing preserved thinking on the Claude API, the check that replayed thinking blocks still match the conversation before them. Without blocks, a replay cannot show a break. For a capture meant to test your harness, use tasks that need reasoning or raise `output_config.effort`.